**Q: My understanding is that if I text several photos to Claude through the iMessage plugin for Claude Code, it can open every one of them, not just the first. Correct?**

Correct. The Messages database `chat.db` stores absolute filesystem paths for attachments, and the iMessage plugin surfaces every inbound image in a message to the assistant as a local path it can open with `Read`. The paths arrive as `image_path`, `image_path_2` and so on. In the other direction, when the assistant sends files, outbound attachments go out as separate messages after the text.